After a film-equipment rental shop replaced its internal certificate authority, the developer signed a fresh server certificate for the gear-availability agent's relay. The dates are valid and the wildcard name is right, yet the log fills with `tls handshake failed`.

In MCP tunnels on Claude Platform, currently in research preview, the proxy logs that line when Anthropic rejects its certificate during inner TLS, the TLS layer between Anthropic and the proxy. Besides expiry and a Subject Alternative Name matching `*.<tunnel-domain>`, there is a third condition: the CA that signed the server certificate must be registered with Anthropic for this specific tunnel.

Here the registered CA is still the old one. The developer registers the new signing CA's certificate for the tunnel that this proxy serves.